**Q: I heard that Claude's plugin for employment lawyers takes jurisdiction into account and can add state-specific material to a policy. Did I get that right?**

Yes. Anthropic describes the Employment Legal plugin for Claude as jurisdiction-aware, and the policies that it drafts come with state supplements. Policy drafting is one of five jobs that Anthropic lists for it. Employment Legal also reviews hires and terminations, classifies workers, tracks leave deadlines, and runs investigations. It is one of the practice-area plugins in Anthropic's Claude for the legal industry guide, where a plugin means an installable bundle of skills, subagents, and connectors.